# Glossary: terms used when retrying a refused Claude request

**Fallback credit.** A beta feature of Claude Platform, enabled with the header `fallback-credit-2026-07-01`, that lowers the cost of retrying a refused request on another model. The supported models are claude-fable-5, claude-fable-5-1, claude-fable-5-2, claude-mythos-5-1, claude-mythos-5-2, claude-opus-5, claude-opus-5-5, claude-opus-5-6, claude-sonnet-5-5 and claude-sonnet-5-6.

**`stop_details`.** The response field that describes a refusal. Its `type` is `"refusal"`, its `fallback_credit_token` carries the token, and its `fallback_has_prefill_claim` signals whether to try continuing the partial response. Python code confirms that `stop_details` is present before reading any of them.

**Credit token.** The value that a retry sends back as `fallback_credit_token`. A retry that redeems it is billed at cache read prices, which differ by model. A retry without it gives up the credit and is billed at the normal price.

**Continuation.** A retry that appends the refused partial response as an assistant turn and includes the token. In the Python SDK, the turn is built by dropping `tool_use` blocks and stripping trailing whitespace from the last block when it is text:

```python
def continuation(content: list[BetaContentBlock]) -> BetaMessageParam:
    blocks = [block for block in content if block.type != "tool_use"]
    if blocks and blocks[-1].type == "text":
        blocks[-1] = blocks[-1].model_copy(update={"text": blocks[-1].text.rstrip()})
    return {"role": "assistant", "content": blocks}
```

The retry's messages are `[*messages, continuation(response.content)]`.

**Caller identity binding.** The rule on Amazon Bedrock, Amazon Bedrock (bedrock-runtime) and Claude Models on Google Cloud (Google managed). These platforms have no workspaces, so the token is bound to the caller identity. Fallback credit is in beta there, and also on the Claude API, Claude Platform on AWS, Microsoft Foundry and Claude Models on Google Cloud (Anthropic managed).